Anthropic-schema client tools cover standard dev operations in the Claude API: bash, file editing, and desktop and browser control. The category consists of `memory`, `bash`, `text_editor`, `computer` and `browser`. Execution stays with the application, which runs each `tool_use` request and sends back a `tool_result`. Their advantage is reliability: because the schema is trained-in, Claude calls these tools more reliably than it would a custom tool that does the same thing.